**Counting which extensions engineers actually use**

A platform lead maintains a dozen MCP servers, skills and plugins for Claude Code and wants to retire the ones nobody touches. His company already collects Claude Code events with OpenTelemetry, but he has been sending surveys to learn what gets used. For a usage chart he needs names only, and the arguments of each call would be clutter.

Claude Code 2.1.352 (December 17, 2026) added `OTEL_LOG_TOOL_NAMES` for this kind of reporting. It logs MCP, skill and plugin names, without tool inputs, in OpenTelemetry's tool events, `skill_activated` events and `plugin_loaded` events. With it set for his engineers' sessions, he can group those three kinds of event by name and see which extensions show up and which never do.